**Sending a token without pasting it into settings**

Carla builds internal tools for a retailer. She has Claude Code call her team's dashboard over HTTP at certain points in a session, and the dashboard wants a bearer token. Her workaround was to paste the token into the project's settings file, which she then had to edit whenever the token changed.

What she has is an HTTP hook, a hook whose `type` is `"http"`. An HTTP hook can put an environment variable's value into a request header:

```
Authorization: Bearer $HOOK_TOKEN
```

This works only for variables that the hook lists in its own `allowedEnvVars`, so Carla must name `HOOK_TOKEN` there. If an `httpHookAllowedEnvVars` setting covers her hook, that list has to name `HOOK_TOKEN` as well before the hook can use it.